A communications coordinator has a plain slide deck about Anthropic and wants it to look as though it came from the company, with the right colors and lettering, without working out the style by eye. The brand-guidelines skill in Anthropic's GitHub repository anthropics/skills covers this job. A skill is a folder of instructions, scripts and resources that Claude loads dynamically for a specialized task, and this one lives at `skills/brand-guidelines/SKILL.md` under the title "Anthropic Brand Styling". It applies Anthropic's official brand colors and typography to any sort of artifact that may benefit from having Anthropic's look-and-feel. Its description also says when to reach for it: "Use it when brand colors or style guidelines, visual formatting, or company design standards apply." The coordinator's deck is a visual formatting job of that kind.